**Q: In the "Claude with Amazon Bedrock" course client, I figured `/format` pastes the whole document into the prompt. Is that what Claude receives?**

No. In the example MCP (Model Context Protocol) client of that Claude Academy course, the value interpolated into the "format" prompt is the document ID. Claude gets the document's content afterward, through tools.

The sequence runs as follows. The client takes the prompt with the document ID filled in and feeds it directly to Claude as a user message. At that point Claude has two things, the instructions and the ID. Claude then uses the available tools to fetch the document content, and it responds with the reformatted result, which for this prompt is the document rewritten in Markdown. The prompt and the tools work together, with the prompt saying what to do and a tool retrieving the text.